Reading a Slack thread and replying in it keep working after an organization sets `allowedMcpServers`, Claude Code's MCP allowlist. The servers behind those two actions belong to the group that bypasses the allowlist check, alongside others such as the organization's `managedMcpServers` entries and the built-in `ide` server. They are the Slack tools of a Claude Tag session, and leaving them off the allowlist doesn't prevent them from loading.